**Which Claude plans get installable artifact apps, and is it on by default?**

As announced on November 24, 2026, Claude's "Install as app" feature was rolling out in beta on all plans, with two exclusions: HIPAA-ready organizations and hybrid deployments can't use it. The default depends on the plan. For Team, the feature is on by default, with full access off; full access is the level at which an app can ask to run programs and read, change, or delete files without asking each time. On Enterprise, the feature stays off until an owner turns it on.